A university's head of IT wants her deputy to run company-wide Claude settings day to day, but she wants to keep the decision about who holds top-level authority. Claude Enterprise centralized management, the admin console at admin.claude.com for a company's parent organization, adds two roles that draw exactly this line. Parent organization owners can manage everything at the parent level, including who holds the owner and admin roles. Parent organization admins can manage everything except those role assignments. The head of IT would hold the owner role and the deputy the admin role: the deputy could then handle settings such as single sign-on and groups, while role assignments stay with owners. Anthropic announced centralized management as generally available on November 5, 2026.